**Checking my understanding of commerce-agents: if I add a new tool to my storefront MCP server, the hosted shopping agent can't call it until I touch the manifest?**

Correct. In the Managed Agents (beta) manifest for Anthropic's commerce-agents shopping agent, the MCP toolset is deny-by-default, so a tool the server adds is unusable until it is enabled in the manifest, `agent.yaml`. Among the enabled tools, reads run without confirmation, while writes use the `always_ask` policy and pause the session until your app replies with a `user.tool_confirmation`. The MCP server also has its own role: it enforces provenance and caps whichever policy the manifest sets. The repository's `docs/safety.md` describes what the server enforces.